**Scrolling a full screen at a time in fullscreen mode**

No default key in Claude Code's fullscreen mode scrolls the conversation by the entire viewport height, since PageUp and PageDown (`scroll:pageUp`, `scroll:pageDown`) cover only half of it. The unbound pair meant for vi-style layouts, `scroll:halfPageUp` and `scroll:halfPageDown`, travels that same half distance. For the whole height, assign keys to `scroll:fullPageUp` and `scroll:fullPageDown` in `~/.claude/keybindings.json`, for example:

```json
{
  "bindings": [
    {
      "context": "Scroll",
      "bindings": {
        "meta+u": "scroll:fullPageUp",
        "meta+n": "scroll:fullPageDown"
      }
    }
  ]
}
```